**What comes back after I define an outcome?**

Python SDK, Claude Managed Agents beta. I send `user.define_outcome`. Is the return value the grade?

No, it is a record of the event you sent. The call looks like this, where `session` is your existing session and `event` is your `user.define_outcome` dictionary:

```python
resp = client.beta.sessions.events.send(
    session.id,
    betas=["managed-agents-2026-04-01"],
    events=[event],
)
```

It returns a `BetaManagedAgentsSendSessionEvents` object. Its `data` list holds a `BetaManagedAgentsUserDefineOutcomeEvent` with these values:

- `id`, the event ID, prefixed `sevt_`
- `outcome_id`, prefixed `outc_`
- `description`, `rubric` and `max_iterations`
- `processed_at`, a timestamp

The grader's verdicts arrive later on the session's event stream. Each `span.outcome_evaluation_end` event carries a `result` and an `explanation`.